A junior engineer at a furniture retailer copies a teammate's cron line for checking Anthropic access records, and it stops with code `2`. In `axt-verify`, Anthropic's open-source verifier for the Access Transparency transparency log (beta), exit status `2` is a usage or configuration error. Four things can cause it:

- A flag is missing or malformed.
- `ANTHROPIC_COMPLIANCE_ACCESS_KEY` is not set. The key is read only from that environment variable, never from a flag or file.
- The API rejects the key with `401` or `403` before any checkpoint has verified.
- The state file is unreadable or belongs to another origin, the fixed name of a different organization's log.

A well-formed invocation looks like this:

```bash
export ANTHROPIC_COMPLIANCE_ACCESS_KEY="<your Compliance Access Key>"
axt-verify --org 25f6429a-3293-49bf-afed-cb312911554b \
  --state /var/lib/axt-verify/25f6429a-3293-49bf-afed-cb312911554b.state \
  run
```